**Why a valid signature cannot tell two child organizations apart**

A parent organization verifies the Access Transparency transparency logs (beta, Compliance API) of two enrolled children, passing `organization_id` on each request as a parent-level key must. Suppose a bug swaps the two IDs. The signature check on the returned checkpoint can still succeed, and the construction of `key_hash` offers no help in spotting the swap.

A key's `fingerprint` is the SHA-256 of its DER `SubjectPublicKeyInfo`, written as 64 lowercase hex digits. The `key_hash` keeps the first 4 bytes of that digest and serves only to match a key to a signature line. It is not an identity. It follows the rule of the ECDSA note-verifier encoding and covers the key bytes alone, so a different origin leaves it unchanged. The Ed25519 key ID in the base signed-note format behaves differently, because it depends on the name.

The ECDSA keys fit existing software: tlog-tiles tooling that handles ECDSA note keys, such as the Go module `github.com/transparency-dev/formats`, accepts the `verifier_key` string of an `ecdsa_p256_sha256` key. Loading that string does not settle whose log a checkpoint describes.

A valid signature from a key on Anthropic's published fingerprint list establishes that the checkpoint came from Anthropic's transparency log service. The binding to an organization is the origin line inside the signed note. For each child, the verifier builds `axt.anthropic.com/<organization UUID>` from the UUID in the Claude Console and requires the checkpoint's origin line to match it.

Comparing against the `origin` field from `GET /v1/compliance/transparency_log/keys` would miss the swapped IDs, as a request naming the wrong child returns that child's origin. The field is informational and is not the value to compare with.